**Q: I assumed zero data retention applies to everything on Claude Platform, so Managed Agents transcripts vanish when a session finishes. Right?**

No. Claude Managed Agents, which is in beta, is not eligible for zero data retention (ZDR). There is one exception: self-hosted Managed Agents under Legacy ZDR.

A session, meaning a running agent instance that works on a task inside an environment, is a stateful resource. Its transcript stays stored after the task ends and persists until you delete it. If you want a transcript gone, deleting it is your job, so don't count on a finished session cleaning up after itself.